# Worked example: which project settings files a Claude Code session reads

Dana uses Claude Code on a non-Windows machine. Her git repository `acme-app/` is not her home directory, and her user owns the root and its `.git` and `.claude` entries.

```
acme-app/
  .claude/settings.json         (shared, committed)
  .claude/settings.local.json   (personal)
  web/
```

**She starts Claude Code in `web/`.** The two project files are located by different rules. The shared `.claude/settings.json` comes from the session's primary working directory, here `web/`, so the committed file at the root isn't used; she would have to start in `acme-app/` for that. The personal `.claude/settings.local.json` is read and written at the repository root, so her saved approvals cover the whole repository. From a worktree, it would be the copy at the main checkout's root. The local file would instead stay with `.claude/settings.json` on Windows, outside a git repository, with the root at her home directory, or with the root, `.git`, or `.claude` owned by another user.

**She examines a path rule.** Although the local file sits in `acme-app/`, a permission rule in it that starts with `/` anchors at the primary working directory, `web/`. A relative sandbox path does the same.

**She moves the session to `acme-app/` with `/cd`.** On v2.1.246 or later, Claude Code now reads both project files from the new directory and places the local file by the same root rules. The committed shared file is picked up.

**She calls `resolveSettings()` from the Agent SDK in `web/`.** This helper reads `.claude/settings.local.json` from the starting directory, which is `web/`.